**Q: First week with the Claude API. My lead gave me "the admin key" to build a chatbot prototype on the Messages API. Will it work?**

It won't, because an Admin API key can't call Claude. Anthropic has two kinds of API key, and the name of each tells you its main job:

- A **Developer API key** works with the APIs that call Claude. Messages, Files, and Managed Agents are examples.
- An **Admin API key** works with the APIs that manage an organization and report on it, such as the Admin API and the Compliance API.

Sending a message counts as calling Claude, so ask your lead for a Developer API key. In the Claude Console, it's labeled simply "API key".